The coordinator agent in Deal Desk, a Claude Managed Agents workshop app from Anthropic's `cwc-workshops` repository, leads an M&A research team. It delegates work to four research sub-agents in parallel and reads lessons from prior deals out of a memory store. It can also reach Linear, using MCP together with a Vault. What it emits is a graded investment thesis.